**Which terms apply if we ship on resumption tokens?**

*Before I build on Resumable Messages in the Claude API, I'd like to know its release status and what agreement it falls under.*

Treat it as a beta feature. Requests opt in with the `anthropic-beta` header set to `resumption-2026-10-08`. Anthropic provides Resumable Messages under your existing agreement with it, for example the Commercial Terms of Service, together with the Beta Services section of the Service Specific Terms. Those are the two texts to read. The feature itself lets one long assistant turn pause and then finish in a later request by means of a resumption token.